**Q: Version number for Anthropic's Small Business plugin?**

A: The plugin's README gives its version as 1.35.4, dated 2026-12-16. That file is small-business/README.md in the GitHub repository anthropics/knowledge-work-plugins, and its closing line reads "Current version: 1.35.4 — 2026-12-16". The README bearing that version describes the plugin, titled "Small Business — Your AI Business Assistant," as having 44 skills across finance, sales, marketing, operations and hiring, plus a router that understands plain English.